**Getting a Cowork session transcript on request**

Sometimes an organization wants the transcript of a Cowork session when it asks for one, rather than events exported through OpenTelemetry monitoring. That on-request retrieval goes through the Compliance API. The plan condition is narrower than for monitoring: a Team plan is enough for OpenTelemetry event export, but transcript retrieval calls for Enterprise.